At a publishing company, the operations director wants Claude active only in Slack channels that have passed an internal request process. Noor, who maintains that process, needs everything else switched off.

Claude Tag settings and the Claude Tag API (beta, Claude Enterprise plan) handle this together, starting in claude.ai:

1. An Owner goes to the **Slack** page in Claude Tag settings and turns off the switch at the top of the **General** tab. The switch at the top of Claude Tag settings is a different one, and it would disable approved channels too.
2. The Owner resets every workspace and channel that has its own setting, since those remain on.
3. Noor's system sets up each approved channel through the API with `enabled` set to `true`.

These steps aren't enough for one-to-one DMs, channels with guests, or shared channels, each of which needs more.